Priya has inherited a phone integration from a colleague who left, and it misbehaves in several ways at once. She wants one checklist to work through before she reads the full Zoom documentation.

The Zoom Plugin, a partner-built Claude plugin for planning, building and debugging Zoom integrations, contains such a checklist. It lives in the anthropics/knowledge-work-plugins GitHub repository under `partner-built/zoom-plugin`, in the file `skills/phone/troubleshooting/common-issues.md`, titled "Zoom Phone Common Issues". The guide covers five problems, each with its own list of checks:

1. A Smart Embed event listener that gets nothing.
2. API calls that fail with 401 or 403 although OAuth works.
3. Data fields missing after migration.
4. Inconsistent URI launches.
5. A call handling API patch that fails.

Priya can match each symptom to one of these headings and work through the checks listed under it.